**Will Claude remember what I said in my research interview?**

*I have Memory switched on in Claude Pro. In December 2025 I did an Anthropic Interviewer session and shared opinions I wouldn't want coloring my everyday chats. Will Claude bring them up later? And could it see my old chats while interviewing me?*

Information flows in one direction only. For December 2025 sessions of Anthropic Interviewer, the research survey tool on Claude Free, Pro and Max, Claude may access information from your previous conversations during the interview if you have Memory enabled. So yes, earlier chats could have been drawn on. The reverse does not happen: your interview responses are not added to your Memory, and they are not used to personalize future conversations with Claude.